For the Specialized Access level of Anthropic's Cyber Verification Program, the Incident Procedure requirement sets the content of the document that a Customer maintains for suspected compromise or misuse of its grant. Three topics must be covered: credential revocation, seat suspension, and notifying Anthropic. A procedure that handles credentials and seats but omits notice to Anthropic falls short at this level. Government entities can meet the requirement through a FISMA Authority to Operate with an annual independent Inspector General assessment against NIST SP 800-53, or through an equivalent national scheme.